More than 120 days of cover (days until on-hand and inbound stock runs out) marks an item "Overstock": no reorder, and a pointer to the slow-mover list. Between 45 and 120 days it is "Fine" and needs no action, while under 45 days it is "Order soon" and belongs on the next cycle. Once cover drops below lead time plus the safety buffer, the status is "Order now". Below lead time alone it is "Too late", since an order placed today shortens the gap without closing it. This ladder comes from the inventory-planner skill in Anthropic's small-business plugin.